**My proof of concept ran on the Claude API, but production goes through Microsoft Foundry and a partner uses Amazon Bedrock. Does the Claude Opus 5.6 switch look the same on each?**

Part of it does. On any platform and from any starting model, first check that the platform offers Claude Opus 5.6. Then update the model ID (`claude-opus-5-6`), along with every SDK, framework, or gateway that has to recognize the new model.

Each of your two platforms adds a step of its own. On Microsoft Foundry, create a deployment hosted on Anthropic. Your partner on Amazon Bedrock should check both the endpoint and the regional prefix. These steps apply to Messages API code whether it currently calls an older Opus model or Claude Sonnet 5 or later.